`client.beta.sessions.resources.list(session.id)` returns the resources attached to a Claude Managed Agents session, and the Ruby SDK places the entries in the result's `data`. One kind of entry differs from the rest: a memory store entry has no `id`. A loop that prints or uses `entry.id` should therefore leave out any entry whose `type` equals the symbol `:memory_store`.

```ruby
listed = client.beta.sessions.resources.list(session.id)
listed.data.each { |entry| puts "#{entry.id} #{entry.type}" unless entry.type == :memory_store }
```